Summaries that the Claude API generates server-side for long conversations come back in the response and are round-tripped through it statelessly. The feature behind them qualifies for zero data retention, although Covered Models are subject to restrictions. HIPAA eligibility does not extend to it. It remains a beta, offered on select models only, under the name threshold compaction, which condenses older context when input tokens reach a configured threshold.